Midway through planning a study, a principal investigator imagines a participant who falls ill and needs a drug that the trial forbids. She wants the site staff to know in advance what happens next. The NIH-FDA Phase 2/3 clinical trial protocol template, which comes with the clinical-trial-protocol skill in Anthropic's anthropics/healthcare GitHub repository, places this in Section 5.3 Lifestyle Considerations. Besides listing diet and lifestyle restrictions, the writer is told to "Describe what action will be taken if prohibited medications, treatments or procedures are indicated for care (e.g., early withdrawal)." Early withdrawal is offered as an example and the template does not make it the only option. The investigator decides on the action for her trial and writes it into Section 5.3.